When no charting tool is at hand, a variance bridge can still be laid out line by line. An illustrative revenue example starts with Q4 Budget Revenue of $10,000K, lists drivers such as `[+] Volume growth (new customers)` at +$800K and `[-] Churn / contraction` at -$350K on separate lines, and ends with Q4 Actual Revenue of $10,550K. Its closing line reads `Net Variance: +$550K (+5.5% favorable)`. Claude is directed to use this text-based waterfall format by the variance-analysis skill of the finance plugin in Anthropic's knowledge-work-plugins repository.